**Q: My deploy script runs `claude plugin install` and I need machine-readable output. What should I parse?**

Add `--json`. Claude Code then prints the result as one JSON object on the last line of stdout. Read only that final line, because any command the marketplace declares is printed ahead of it and would break a parser that consumes all of stdout.

```bash
claude plugin install formatter@my-marketplace --json | tail -n 1
```

You can rely on three fields every time: `command` names the subcommand that ran (such as `install`), `outcome` is either `ok` or `failed`, and `message` describes the result in human-readable text. Treat everything else as optional. Fields such as `pluginId`, `scope` and `failureCode` show up only when they apply to that result.